# The Non-Lawyer Gate in `/ip-legal:fto-triage`

Anthropic's claude-for-legal repository contains an intellectual property plugin, ip-legal, and one of its skills is `/ip-legal:fto-triage`. FTO stands for freedom to operate, the question of whether existing patents block a product, process or feature. The skill offers a structured first look at that question and never issues an FTO opinion, a limit it calls "the loudest guardrail in the plugin."

That limit carries extra weight when the person running the triage is not a lawyer, so the skill contains a checkpoint called the non-lawyer gate. Before issuing output, Claude is instructed to read `## Who's using this`. If the Role is Non-lawyer, the output states that it is a research triage and not legal advice. It warns that launching the product, continuing to sell it, or investing in it on the triage alone has legal consequences, among them strict liability for patent infringement and enhanced damages for willfulness. Patent counsel needs to evaluate before the user moves.

The gate adds a document and takes none away. Claude is told to generate a 1-page brief that the user can bring to an attorney, with the aim of cutting the time that conversation takes. It contains the product description, the jurisdictions in scope, the search that was run and what wasn't searched, the patents surfaced with their claim-chart first-pass reads (element-by-element comparisons of a claim with the product), the open questions, and three questions to ask the attorney.

Alongside the brief, the non-lawyer receives the full triage memo. The instruction is explicit: "Do not withhold the analysis." Claude must also flag that the triage is a privileged research document that should not be forwarded to non-attorney third parties.